A private equity associate is told the colored box on a deal-overview slide needs the firm's colors and a thin, darker outline. He looks at the XML and sees two color values close together.

The filled-rectangle pattern in the pitch-deck skill's PowerPoint XML Reference (Pitch Agent plugin, anthropics/financial-services) separates them. Both sit inside the shape properties element `<p:spPr>`:

```xml
<a:solidFill>
  <a:srgbClr val="E67E22"/>
</a:solidFill>
<a:ln w="12700">
  <a:solidFill>
    <a:srgbClr val="D35400"/>
  </a:solidFill>
</a:ln>
```

The first `<a:solidFill>`, directly under `<p:spPr>`, colors the interior. The `<a:ln>` element is the border and has its own `<a:solidFill>`. Its `w` attribute is the border width in EMUs, PowerPoint's measuring unit, and 12700 EMUs equal 1 point, so this outline is one point wide. The orange `E67E22` and darker `D35400` are placeholders, which he swaps for his template's brand colors in a backup copy of the deck.